Section 1 of an English Language Arts lesson plan is supposed to carry the standard's statement word for word, with no rewording. To get that text for a code such as RL.4.3, RI.6.6, RF.1.2b, W.8.1 or L.5.4, Claude is directed to query the Learning Commons Knowledge Graph through `find_standard_statement` with the subject argument below:

```
academicSubject="English Language Arts"
```

This is the first step of the ELA call sequence in the `k12-lesson-plan-creation` skill of Anthropic's k12-teacher-skills repository.